**Do mid-conversation system messages replace Claude's top-level `system` field?**

*We just found out that the Claude Messages API accepts `role: "system"` entries inside `messages`. Nice! So should we move our whole system prompt in there and drop the `system` parameter, or is it one or the other?*

You don't have to choose, since one request can use both. Keep the top-level `system` field for instructions that should hold across the whole conversation, such as "You are a code review assistant." Save `role: "system"` messages for two cases: instructions that matter only later in the session, and instructions you want to add while keeping the cached prefix valid. Editing the top-level field changes the start of the prompt and invalidates the cache for everything after it. Supported models include Claude Opus 5.6.